**Q: I've been using Bolna for voice agents for a while, and before I hook it up to Claude I want to be sure I've got this right. The connector isn't just for viewing, is it? My understanding is that Claude could actually change or even remove one of my agents.**

You have it right. Alongside its read tools, the bolna connector on the Claude marketplace has write tools that do three things: create an agent, update an agent's prompts and settings, and delete an agent. So Claude can add a new Bolna phone-calling agent, revise the prompt or settings of an existing one, or remove it. The connector still cannot place calls, start batches, purchase phone numbers or spend balance.